Writing her first new check for a demo, a data engineer is about to hand-build fake messages and fake settings. A colleague suggests she look at what is already prepared for reuse.

The Browser Use Demo in Anthropic's claude-quickstarts repository keeps its key fixtures, pytest's reusable pieces of test setup, in `conftest.py`. For stand-ins, `mock_streamlit` gives a complete Streamlit mocking setup, `mock_browser_tool` mocks `BrowserTool`, and `mock_asyncio_loop` supplies a controlled event loop. For test data, `sample_tool_result` offers various `ToolResult` configurations, `sample_messages` provides diverse message structures, and `edge_case_messages` holds messages designed to trigger edge cases. Two fixtures handle environment variables in opposite directions: `mock_environment` sets them up, and `clean_environment` removes them.

For her fake messages she can start from `sample_messages`, and for settings from `mock_environment`.